The active profile of Claude Platform's `ant` CLI is shared between shells. After `ant auth login --profile admin --admin`, which signs in with the `org:admin` scope, `admin` becomes the active profile in your other shells as well. Clients there that rely on the active profile, such as the `ant` CLI, can run as an admin until you switch back. The shell with `ANTHROPIC_AUTH_TOKEN` exported and `ANTHROPIC_API_KEY` unset behaves differently: the SDK and the CLI send the exported token on every call, whichever profile is active.